Listeners in the email-agent demo (repository anthropics/claude-agent-sdk-demos, TypeScript) are event-driven scripts that need two things from the backend: a way to act on emails and a way to send notifications. The demo's Listeners specification supplies both when the manager is constructed. An `EmailAPI` object goes in as the first argument, and a callback that forwards each notification to `broadcastNotification` goes in as the second:

```typescript
new ListenersManager(
  this.emailApi,
  (notification) => this.broadcastNotification(notification)
);
```

That call sits in the constructor of `EmailSyncService`, which creates the `EmailAPI` itself and imports `ListenersManager` from `../ccsdk/listeners-manager`.